**`read_page` sees visible elements unless told otherwise**

`read_page` returns a webpage's accessibility tree as text in the browser use tool (`browser_toolset_20260801`) on the Claude API, and its optional `filter` sets the coverage. Leave `filter` out and the result holds every visible element. Pass `"interactive"` and it shrinks to the visible elements that can be interacted with. Only `"all"` adds elements lying outside the viewport. This input asks for the widest read:

```json
{ "filter": "all" }
```

The executor in your application, which runs the browser, applies the filter when it builds the result.